**Do I need to track more than one latency number when tuning our agent?**

*We've got a research agent on the Claude API, and I've been happily shaving seconds off the finish time. A teammate says I should also log when users first see something on screen, which feels like overkill to me.*

Your teammate has a point if that wait is one you care about. A change that shortens the whole task's time (every model call and tool run included) can push a second wait the wrong way, such as time to first visible output, the delay until the first text or tool call appears after any thinking. Record both waits, timing the current setup beside the change in the same run. Unless you pick a worst acceptable value for the second wait, its limit is no worse than today.